Someone asked to submit an ID and selfie to use Claude may wonder whether that information ends up in model training. It does not. Anthropic requests only the minimum needed to verify identity, and it uses what it receives solely to establish who the user is and to satisfy legal and safety obligations. These commitments apply to the data gathered through identity verification on Claude.